**A plugin's details menu in Claude Code**

The details menu is what you get when you press **Enter** on a plugin in the **Installed** tab of Claude Code's `/plugin` panel. It offers **Disable plugin** or **Enable plugin**, along with **Update now** and **Uninstall**. Plugins that take settings get up to two further items, **Configure options** and **Configure**. A plugin at **Managed** scope, installed by your organization, can't be enabled, disabled, or uninstalled from this tab.